`ping` and `curl` are the two tools that the Zoom plugin's troubleshooting guide uses to test connectivity for the Windows Meeting SDK. `ping` checks DNS resolution and `curl` checks HTTPS connectivity, each against `zoom.us` and `us01web.zoom.us`. If a proxy is required, the guide places its settings in the `InitParam` struct, next to `initParam.strWebDomain = L"https://zoom.us"`.

```bash
# Test DNS resolution
ping zoom.us
ping us01web.zoom.us

# Test HTTPS connectivity
curl https://zoom.us
curl https://us01web.zoom.us
```